Launch day went fine for Ingrid, an Owner of her marketing agency's Claude organization on the Team plan. Claude now answers in two Slack channels. Her notes for next week hold three open questions: what Claude should be allowed to reach, how to keep costs in hand, and how to bring in the remaining teams gradually.

Those questions concern Claude Tag, the product that puts Claude to work in Slack channels, and one tutorial addresses all three. The Claude Tag admin guide on Claude Academy, at `academy.claude.com/tutorials/claude-tag-admin-guide`, covers what comes after launch, including access, spend, and a phased rollout.

Ingrid can work through it with the matching admin pages open. What Claude can reach is set under **Claude's access** at `claude.ai/admin-settings/claude-tag`, and the spend limit is changed at `claude.ai/admin-settings/usage/claude-tag`.